`allowed_domains`, `blocked_domains` and `url_sources` are the three optional web fetch parameters in the Claude Messages API that narrow which URLs get fetched. The first permits only the listed domains, and the second forbids the listed ones, such as `["private.example.com"]`; these two cannot be combined. The third, set as below, excludes URLs that appear only in client-side tool results.

```json
{
  "type": "web_fetch_20250910",
  "name": "web_fetch",
  "allowed_domains": ["example.com", "docs.example.com"],
  "url_sources": {
    "client_tool_results": { "type": "none" }
  }
}
```